An HR analyst wants to grade her company's employees against "the average person's" AI skills, and she plans to use the percentages in Anthropic's AI Fluency Index (February 2026) as the yardstick.

The sample doesn't support that use. It reflects only Claude.ai users who engaged in multi-turn conversations during a single week in January 2026. Anthropic noted that these users likely skew towards early adopters who are already comfortable with AI and may not represent the broader population. The figures are a baseline for that population, not a universal benchmark.

Two further limits affect her plan. One week of data cannot capture seasonal or longitudinal effects, so it shows no trend over time. The focus on Claude.ai also means it does not capture how people interact with other AI platforms. She can cite the numbers as context, labeled with that population and week.